**Finance asked for our spend numbers from Claude Platform on AWS. If I hand them a role with `Get*` and `List*`, do they get costs, and what organization records come along with it?**

They get the organization's usage and cost data, and several other records too. The same IAM wildcards let the role read each Claude Managed Agents agent and environment, plus every user profile in the account. The organization's Activity Feed is readable as well, but only if the Compliance API is on.

These wildcards come with `AnthropicReadOnlyAccess`, `AnthropicInferenceAccess` and `AnthropicLimitedAccess`, and they also open content such as files and session conversation history in every workspace. For a narrower role, write a custom policy with just the needed actions: `ListAccountUsage` authorizes the usage route and `ListAccountCost` the cost route.